**Remove**, shown beside an import under **Import history** in **Settings > Import & export**, follows two project rules in Claude Desktop 20.24353.0 or later on third-party (3P). When it deletes a project, it deletes that project's memory notes with it. It keeps a project in which the user started a chat, a task, or a Code session. **Remove** can't be undone.